**Settings reload in Claude Code**

Settings reload is Claude Code's practice of watching settings files and re-reading them when they change. It covers user, project, local and managed settings. Most edits apply to the running session without a restart, including edits to `permissions`, `hooks` and credential helpers such as `apiKeyHelper`. Managed settings that arrive through MDM or from the claude.ai console work differently: they reach a running session on a schedule rather than on save. Some keys, such as `model`, are read only once at session start and aren't affected by a reload.